**Getting notified when an encryption key stops working**

An organization that uses a customer-managed encryption key with Claude Platform can be told when its key management service persistently refuses that key, and told again once the key is usable. The first notice arrives as the `external_key.failed` event and the second as `external_key.recovered`. Both are delivered through organization webhooks, a beta feature that gained these two event types on November 16, 2026.